**Predict the upload: what name and content type does the Anthropic Go SDK send?**

In the Go SDK, a file parameter in a multipart request has the type `io.Reader`, and the reader's contents travel as a multipart form part. Two rules label that part. The file name comes from a `Filename()` or `Name()` method on the reader and is empty when there is neither. The content type comes from a `ContentType()` method and falls back to `application/octet-stream`. Apply the rules to three values of the `File` field in `anthropic.FileUploadParams`.

**Case A.** The bare result of `os.Open("/srv/exports/orders.json")`.
*Answer:* An opened file has `Name()`, and the SDK keeps the part of the path after the last `/`, giving `orders.json`. The type is the fallback, `application/octet-stream`.

**Case B.** A bare `strings.NewReader("my file contents")`.
*Answer:* The reader offers none of the three methods, so the name is empty and the type is again `application/octet-stream`.

**Case C.** The same string reader wrapped as `anthropic.File(strings.NewReader("my file contents"), "custom-name.json", "application/json")`.
*Answer:* The helper takes a reader, a file name and a content type, and sets both labels: `custom-name.json` and `application/json`.

The wrapper works for files on disk too. This version of Case A replaces the path-derived name and prints the `ID` from the returned metadata:

```go
file, err := os.Open("/srv/exports/orders.json")
if err != nil {
	panic(err)
}
defer file.Close()

fileMetadata, err := client.Files.Upload(context.TODO(), anthropic.FileUploadParams{
	File: anthropic.File(file, "october-orders.json", "application/json"),
})
if err != nil {
	panic(err)
}
fmt.Println(fileMetadata.ID)
```